Two user profiles are needed for an end customer who serves Claude to customers of their own, when a platform offers Enterprise Frontier Safeguards (EFS) on Amazon Bedrock. A user profile identifies an end customer to Anthropic. The reason for the second one is scope: EFS, which keeps retained prompts and responses in customer-controlled storage, applies only to that end customer's internal use.